Claude's Google Drive connector, once turned on in a conversation, handles requests such as these:

* Find the design brief for the onboarding project in Drive and summarize the open decisions
* Read the Q3 budget spreadsheet and say which lines are over plan
* List the files worked on in the last week
* Create a Drive file containing the summary Claude just wrote

Follow-up questions can stay in the same conversation, whether they concern another file or a detail in the same one.